Response mapping code often copies a fixed set of fields and discards the rest. In a gateway, proxy or library that sits between callers and the Claude API, check that list against what conversations on models with preserved thinking require. The caller should receive thinking blocks even when their text is empty, and one array also has to survive the trip back. If your mapping omits it, add `input_transformations`.